The `oss-review` skill of Anthropic's `ip-legal` plugin (claude-for-legal repository) tells Claude to begin by loading the practice profile at `~/.claude/plugins/config/claude-for-legal/ip-legal/CLAUDE.md`. If placeholders are present in that file, Claude stops and has the user run `/ip-legal:cold-start-interview`, the interview that writes the profile. When the profile points to an uploaded OSS (open source software) policy, Claude reads that as well, and the skill treats it as the source of truth for the team's accepted, review and banned licenses.